**`event_deltas=["agent.message"]` on the Python session stream**

`event_deltas=["agent.message"]` is the argument that opts one connection in to text previews in Claude Managed Agents (beta). In the Python SDK it goes to `client.beta.sessions.events.stream`, which opens the session-level stream. The usual order is to open the stream, send the `user.message` inside the `with` block, and then iterate over events. The opt-in covers only this connection.

```python
with client.beta.sessions.events.stream(
    session.id, event_deltas=["agent.message"]
) as stream:
    client.beta.sessions.events.send(
        session.id,
        events=[
            {
                "type": "user.message",
                "content": [{"type": "text", "text": "List the open tasks."}],
            },
        ],
    )
    for event in stream:
        print(event.type)
        if event.type == "session.status_idle":
            break
```